**`BetaGoogleManagedStorageRegionSuspended`**

`BetaGoogleManagedStorageRegionSuspended` is the region status with `type: "suspended"` for customer-owned storage, the control that sets an end customer's Cloud Storage bucket per region for Claude on Google Cloud's Agent Platform. It appears in the Claude API's Google-managed data controls (beta). The status means that Anthropic has withdrawn or paused its approval of customer-owned storage for this user profile. As a result, the region does not apply the storage control. The object's fields are `type` and `effective_bucket`.